Tomás was building a dashboard for his Claude Enterprise organization and got stuck on the URL. He had two identifiers in a config file and did not know which went where, and for one panel he had no release identifier at all because he just wanted the current release.

The Get Plugin Version endpoint of the Claude API's Plugins API takes two path parameters. `plugin_id` is the Plugin's ID, which starts with `plugin_`. `version` is either a Plugin Version ID, which starts with `pluginver_`, or the word `latest`, which selects the newest version. The prefixes show which identifier belongs in which position:

```
GET /v1/organizations/plugins/plugin_01JyHfbRkZvD1gW7oTqXc3Ne/versions/pluginver_01KaZmQpRsTuVwXyZ2b4c6d8
GET /v1/organizations/plugins/plugin_01JyHfbRkZvD1gW7oTqXc3Ne/versions/latest
```

The second form suits his current-release panel.